In the release pipeline of a shipping-label agent, schema changes run under a deploy account, while the long-running servers sign in to PostgreSQL as `label_app`. The developer needs `label_app` to be able to use whatever the deploy account changes, without a person stepping in at each release.

Self-hosted Claude Managed Agents handles this with `store.migrate_grant_to` (`CMA_STORE__MIGRATE_GRANT_TO`). The setting names the database role that the servers use when a different role runs the `migrate` command, and every migration then grants that role the privileges it needs. It has no default and applies only with the PostgreSQL backend.

```yaml
store:
  backend: postgres
  migrate_grant_to: label_app
```

The value is the servers' role, not the role that runs `migrate`. A Kubernetes deployment sets the Helm chart's `migrate.grantTo` value instead of this setting.